**Q: We're taking an agent to production. Does the Claude Agent SDK ship with an eval framework we can plug into?**

According to Anthropic's Agent SDK workshop, which covers the Python API, the SDK doesn't have a built-in eval harness yet. An eval harness is code that runs test cases against an agent and scores the results. For production agents, most teams build a simple one themselves, in three steps:

1. Keep a list of (prompt, expected_behavior) pairs.
2. Run the prompts through the agent.
3. Have a model judge the outputs.

The workshop's authors say they are working on better guidance in this area.